A backend lead keeps leaving the same three comments on her team's changes: a query was built by joining strings, a new route has no login check, and a password sits in a settings file. She wants those rules written where the team's coding agent will see them. Anthropic's guide "Scaling agentic coding across your organization" calls this practice policy-as-code enforcement, which means creating explicit security policies in CLAUDE.md files that Claude Code can reference. The guide's three example policies match her comments, and she can put them in her CLAUDE.md file as written:

```
All database queries must use parameterized statements
API endpoints require authentication middleware
No hardcoded secrets in configuration files.
```

Each policy is a plain, explicit statement, and once it is in the file Claude Code has it available to reference.